**`DANGEROUSLY_OMIT_AUTH` and a hosted MCP Inspector**

`DANGEROUSLY_OMIT_AUTH` must not be set on any MCP Inspector instance that someone other than you can reach. The Inspector, a tool for testing Model Context Protocol servers, binds `127.0.0.1` by default, and its backend spawns processes. Putting it on a network is therefore a decision to make deliberately. Whichever hosting shape you choose, whether a LAN address, a reverse proxy or a container, leave authentication on.